An LLM gateway's budget isn't the only way to cap what Claude Desktop users consume. The app can also restrict the number of tokens for each user, independently of the gateway's budget, and give a warning before a user reaches that cap. Administrators configure this per-user token limit with Claude Desktop's token limit keys, and should confirm where it applies.